Writing text for a Printify product, copying a listing that the seller already owns, and adding sizes, colours and personalization are all tasks that one Claude marketplace plugin handles alongside creating new Etsy listings from a photo and a few facts. That plugin is Create Listing for Etsy.